# Decision guide: three questions about a Claude API federation rule

A workload identity federation rule mints OAuth access tokens for an external OIDC identity, with a service account as its target. These questions come up when an administrator operates or retires one through the Claude API's beta federation endpoints.

**Which credential can archive the rule?**

- If the rule's `oauth_scope` is `workspace:developer` or `workspace:inference`, use an OAuth access token with the `org:admin` scope on the Archive Federation Rule endpoint. Either `ant auth login --scope org:admin` or a workload identity federation rule can supply that token.
- If the rule has some other `oauth_scope`, a Console session may be needed.
- If all you hold is an Admin API key, get an OAuth token, because the endpoint does not accept Admin API keys.

**Must the target service account be a member of the token's workspace?**

- Yes, when the rule is enabled through `workspace_ids` or `applies_to_all_workspaces`.
- For the default workspace, that requirement is already met, since the service account is implicitly a member there.
- No membership is enforced when the legacy `workspace_id` binding is the only one that the rule carries.

**Is archiving enough for what you want to stop?**

- To stop new tokens, archiving is enough: exchanges through the rule end immediately.
- To end access by tokens already issued, archiving alone is not enough. Anything minted before the archive remains valid until it expires.